Taking over a bike-share company's rider-help assistant, an engineer wants to know what her terminal login for the Claude API is allowed to do, and how to change that.

In the `ant` CLI, permissions are OAuth scopes. The scope set is requested at login with `--scope` and persists on the profile, the saved login, so every token that the profile mints carries the same set. To see what the active token carries:

```sh
ant auth status
```

`scope` is also a config key that `ant profile set` can edit. Like other config edits, the change doesn't take effect until a fresh login under that profile:

```sh
ant auth login --profile <name>
```

Privileged scopes such as `org:admin` are outside the default set, and the server grants one only if her role actually has it.